# Five mistakes to avoid late in a database restore

Each item below concerns self-hosted Claude Managed Agents after the restored database has been swapped in and the old release (the one the backup came from) is being started.

**Supplying only the current encryption key.** After a key rotation that happened since the backup, one key is not enough. Put the newest key in `CMA_STORE__CREDENTIALS_ENCRYPTION_KEY` and the key from the time of the backup in `CMA_STORE__CREDENTIALS_ENCRYPTION_KEYS_RETIRING`, in the server's Secret or `.env`.

**Expecting Helm to start autoscaled servers.** On Kubernetes, this command, run from the old archive's top directory, deploys the server chart alone:

```bash
helm upgrade cma-server kubernetes/server/chart --namespace cma-server -f cma-server-values.yaml --wait
```

With autoscaling on, it doesn't start servers that were stopped. Those need the two-step procedure for autoscaled servers.

**Overlooking the dispatcher when that command fails.** If Helm reports failure although the servers are ready, look at the environment key of the dispatcher, the component that manages sandboxes. That key might be newer than the backup.

**Running `docker compose` in the client terminal.** On Docker Compose, records are corrected from a second terminal where the client points at the server. A `docker compose` command there would pass the client's variables to the server.

**Opening saved workspace files casually.** The `.tar` copies of sessions' `/workspace` directories hold content that an agent wrote. Inspect each with `tar -tf` to see that the expected files are present, unpack it in an empty directory, and don't run `git` in that directory. An editor or shell prompt that invokes `git` counts too.